# Diagnosing Duplicates with Threads and Auto-Resume in the Ruby SDK

Repeated messages, repeated work and repeated text have different causes in the Anthropic Ruby SDK. This entry covers two beta features: message threads, which keep a conversation on the server, and `BetaAutoResumeMiddleware`, which continues turns that stop early.

**Symptom: the user's message appears twice in the thread.**
Cause: the code resent a message after `send_message` or `stream` failed, although the thread had kept it. Fix: check whether `thread.messages` is longer than it was before the call. If so, retry by calling `send_message` with no messages. If not, repeat the original call.

**Symptom: output was billed twice, or a tool ran again.**
Cause: an automatic resume failed or the code left its stream, and trying again started the call from the beginning. This is the expected behavior. To prepare the retry, pass the call's params again, since the thread otherwise uses its own. The thread retains the call's container, plus `system_` and `tools` when that call created the thread. If the call started the container, first use `thread.update` to set `container` to `nil`, or to just its `skills` when it has some.

**Symptom: the same text shows twice in a streamed reply.**
Cause: with auto-resume on, a fallback model begins the text again, so text before a `fallback` block can recur after it. Fix: read the stream's events, because `stream.text` omits that block. When the block arrives, clear the reply's displayed text since the last tool result, and send the history back without changes.

Fallbacks in this setup come from the `fallbacks` request param, where it is available, because `BetaRefusalFallbackMiddleware` can't be used together with `BetaAutoResumeMiddleware`. They are not tried after a turn has resumed.